**The admins made the change, and the error is still there**

Five minutes ago, the Google Cloud admins at an event-ticketing company confirmed that they had loosened a policy. The developer reran her setup command right away and again saw "do not belong to a permitted customer".

She is linking the project in the Verification Portal, where cloud accounts are connected to Anthropic, and the command grants a role to Anthropic's verifier service account. A domain-restricted sharing policy in Google Cloud allows IAM grants only to members of the company's own organization, which is why it can block this grant. The error may also read "not in permitted organization".

A change to that policy can take up to 15 minutes to apply, so a failure after five minutes doesn't show that the admins got it wrong. She should let up to 15 minutes pass and then run the command again.